Porting an insurance-quote comparison backend from Python to Java, a developer reaches the code that sorts new agent threads into "part of a workflow" and "everything else." The Python version tested for `None`, and the Java equivalent isn't obvious.

The event involved is `session.thread_created` in Claude Managed Agents (beta, header `managed-agents-2026-04-01`). It marks a new multiagent thread and includes `workflow_run_id`. For a workflow run's thread the value is the run's ID, and for any other thread it is `null`. SDK languages express this differently:

| Language | Field | No run |
| --- | --- | --- |
| Python | `workflow_run_id` | `None` |
| Ruby | `workflow_run_id` | `nil` |
| Java | `workflowRunId` | `Optional.empty()` |
| Go | `WorkflowRunID` | `""` |

The Java code should therefore treat `Optional.empty()` as "not a workflow run's thread." PHP names the field `workflowRunID`, and C# uses `WorkflowRunID`.